Sales reps using an email drafting plugin want to watch the draft form word by word, and the developer wants a closing status line that says how generation ended and which model wrote it.

The plugin uses the Python SDK with `claude-opus-5-6` and server-side fallback, the Claude API beta (header `server-side-fallback-2026-07-01`) that retries a refused request on another model in the same call. Visible text comes from `content_block_delta` events whose delta type is `text_delta`. The stop reason arrives on `message_delta`, a good place to report the tracked model too.

```python
model = None
for event in stream:  # client.beta.messages.create(..., stream=True)
    match event.type:
        case "message_start":
            model = event.message.model
        case "content_block_start":
            if event.content_block.type == "fallback":
                model = event.content_block.to.model
        case "content_block_delta":
            if event.delta.type == "text_delta":
                print(event.delta.text, end="", flush=True)
        case "message_delta":
            print(f"\n{model} {event.delta.stop_reason}")
```

When `stop_reason` is `refusal`, the draft is discarded because no model answered.